Unnecessary API calls and slow answers are two problems that the service layer of a Claude-powered support agent can help address. That layer is the API wrapper, an HTTP service that takes the customer's input and returns the Assistant response. A developer who wants it to respond faster and call the API less when no call is needed can give the service caching, which can improve both.